**Worked example: annotating a Python worker loop for an operations runbook**

An engineer is documenting a webhook-triggered worker for Claude Managed Agents self-hosted sandboxes. A worker is the process that claims queued sessions and runs their tool calls. After a `session.status_run_started` event, this Python SDK code drains the queue:

```python
import os
import anthropic

environment_key = os.environ["ANTHROPIC_ENVIRONMENT_KEY"]
environment_id = os.environ["ANTHROPIC_ENVIRONMENT_ID"]
client = anthropic.AsyncAnthropic(auth_token=environment_key)


async def run_queued_work() -> None:
    async for work in client.beta.environments.work.poller(
        environment_id=environment_id,
        environment_key=environment_key,
        block_ms=None,
        reclaim_older_than_ms=2000,
        drain=True,
        auto_stop=False,
    ):
        await client.beta.environments.work.worker(workdir="/workspace").handle_item(
            work_id=work.id,
            environment_id=environment_id,
            session_id=work.data.id,
            environment_key=environment_key,
            work_secret=work.secret,
        )
```

**Note 1, on `client.beta`.** Both calls sit in the beta namespace. Deploying self-hosted workers requires the beta header `managed-agents-2026-04-01`, so the runbook records that string. For teammates new to the term, the engineer adds that beta headers unlock experimental features and new model capabilities ahead of their arrival in the standard Claude API.

**Note 2, on `session_id=work.data.id`.** The `handle_item()` method downloads skills, runs tool calls, posts results back and returns. The session that the ID names is stateful, and its transcript stays in place until someone deletes it. The runbook therefore lists transcript deletion as its own task, apart from the loop above.

**Note 3, on data handling.** The engineer lists the endpoints that the Managed Agents terms cover: `/v1/agents`, `/v1/sessions` and `/v1/environments`. For all three, zero data retention (ZDR) is unavailable unless the deployment is self-hosted Managed Agents under Legacy ZDR, and HIPAA eligibility is unavailable.